**MCP Inspector results**

The MCP Inspector, the browser-based testing tool included in the Python SDK for the Model Context Protocol (MCP), shows two things after a tool runs: the success status and the actual data that the tool returned. With both on screen, a developer can verify that the tool works correctly by comparing the returned data with the expected output.